The Claude Science desktop app, now closed, is the version a person has if they downloaded a separate app called Claude Science or ran its install command on Linux. The current Claude Science arrives another way: the user or their organization adds it to Claude, which they use on claude.ai or in the Claude desktop app, the app for using Claude on a computer.